**Q: I run a small nonprofit and our board keeps asking for "an AI policy." Does Anthropic have a walkthrough for doing this with Claude, and how long does it take?**

Yes. Claude Academy has a use case called "Generate an AI policy," and it is estimated at 15 minutes. It shows a nonprofit how to have Claude write an AI usage policy built for that particular organization. The policy covers data privacy, appropriate use cases, staff guidelines and ethical considerations, all shaped around your mission and the need to protect your beneficiaries, meaning the people you serve. The worked example is a youth mental health nonprofit with 75 staff and 200 volunteers. Because legal requirements differ by location, have legal counsel review the draft before your board adopts it.